At noon a concert's presale ends, and the ticketing chatbot must start offering general admission to fans who are already mid-chat. The developer's workaround was to swap in a different system prompt at noon. On Claude models with preserved thinking, that can invalidate the earlier thinking and earn a 400 error from the Claude API.

The top-level system prompt should be identical on every request. The new instruction goes into the conversation as a message with `role: "system"`, which Claude treats as coming from the operator, the company running the bot:

```json
{
  "role": "system",
  "content": "The presale has ended. You can offer general admission tickets."
}
```

This works only on a model that accepts system messages. The message is added after the newest user message and stays there on later requests. It doesn't guarantee compliance, so hard limits still belong in the code that runs the ticketing tools.